A parser for token requests from a self-hosted Claude Managed Agents server should skip unrecognized fields. The fields it can expect are `"version": 1`, `"purpose": "inference"`, a `request_id`, a `session` object with `id`, `agent_id`, and `environment_id`, and a `principal` object with `issuer` and `subject`. That last object stands for whoever created the session. All of it arrives as the body of a `POST` request to the callback that you build for the `oauth_exchange` credential supplier.